Kofi is the Primary Owner of a manufacturing company's Claude Enterprise organization. He is briefing his security team on sending prompts to the company's own server for a check, and a colleague asks what the admin setting for this looks like.

The relevant screen is the Inference hooks settings, which include an option named "Enforce verdicts". A verdict here is the allow or deny answer that an organization's AI security server returns for each governed prompt in claude.ai, Cowork, and Claude Code. When Anthropic announced the inference hooks beta on August 5, 2026, it showed those settings with "Enforce verdicts" turned on and prompts being sent to the organization's endpoint first. Kofi can carry out the setup himself, since it needs the Owner or Primary Owner role in an Enterprise organization.